**Customer swears everything is done on their end. Could the fault be ours?**

*Q:* Our end customer confirms that Anthropic approved them for zero data retention (ZDR) and that they linked the user profile to the approved organization. The `data_retention_exemption` status still isn't `active`.

*A:* It could be. Check three things on your side. You need every prerequisite, including a Legacy ZDR arrangement, your company's approval for Enterprise Frontier Safeguards, and a Claude API organization set to **Customer use** without HIPAA readiness. An admin must have accepted the **Platform Zero Data Retention terms**. The user profile's `access_type` must be `application`. If the end customer is approved and the status still isn't `active`, ask your account team to have Anthropic check the user profile. Until then, their requests stay in the workspace with 30-day retention.